After Anthropic suspends access under the Enterprise Frontier Safeguards beta, the request to restore it goes to your Anthropic account team. A Safety Case (a potential policy violation sent for your review) that hasn't closed yet still needs its response too. Plan for one limit: for as long as a suspension covers the whole organization, your key is rejected by the Safety Cases API.